When a matter is finished, Anthropic's litigation-legal plugin (claude-for-legal repository) relocates its folder from `matters/<slug>/` to `matters/_archived/<slug>/`. Ahead of the move, Claude is told to verify that the folder is there and to add a dated "Closed" entry to `history.md`. One step is conditional: only where the finished matter was also the active matter does `Active matter:` get reset to `none — practice-level context only`. All of this is the logic of `/litigation-legal:matter-workspace close <slug>`.